A travel-planning service has a Claude Opus 5.5 agent at `medium` effort that assembles itineraries, and the product lead wants it faster and cheaper. The developer sees two options: drop the effort level to `low`, or tell the agent that time matters and show it the elapsed time on every request.

Both options trade quality for savings, but by different amounts. In Anthropic's measurements on Claude Opus 5.5, lowering effort to `low` saved more time and more cost than the two time-related changes did, and it also lost more score. The time changes at `medium` were the milder trade: on the median DRACO research task they cut time by 47% and cost by 60%, with an average score 4.1 points lower.

The developer can run both configurations on real itinerary requests, then choose by how much score loss the product can accept.